# The shared weekly limit for Mythos and Fable on Max and Ultra

By Thursday, open-source maintainer Callum has hit a limit on Claude Mythos 5.1 while triaging vulnerability reports on his Max plan. He figures he can move to a Claude Fable model for a fresh allowance.

That won't give him one. Callum has Mythos through the Cyber Verification Program (CVP), Anthropic's program for verified security professionals. On Max and Ultra plans, Claude Mythos and Claude Fable models share up to 50% of the weekly usage limit, so time on either family draws from the same portion. This usage also counts toward his regular usage limits and isn't added on top of them.

Once the shared portion is used up, Callum has two options. He can continue with usage credits, if they're turned on, or he can switch to another model.